**Q: For our cost plan I sorted Claude configurations by model tier and assumed that's also cheapest to priciest per run. Any problem?**

There is one: tier order cannot be trusted to give cost order, since adjacent tiers' measured cost bands overlap. In one program, the top tier at low effort was run twice against the mid tier at medium effort. Its per-run cost came to about 0.8× the mid tier's in one draw and about 1.5× in the other, and it solved more cases both times.

The sample is small (the mid-tier configuration was itself a single draw), so read it as evidence of overlap and not as a fixed ratio. Order your configurations by cost measured on your own eval.